Which beta header should a request carry when Claude's available tools need to change partway through a Messages API conversation? The model comes first: it must be one that supports mid-conversation system messages, for example `claude-haiku-5-5` or `claude-opus-5-6`. Two headers can then switch on mid-conversation tool changes, and one is enough. A platform that takes only `mid-conversation-tool-changes-2026-07-01` gets that value. On a platform that accepts both, the right choice is `inline-tools-2026-09-15`.